**If I omit `Type` in a Go request struct, won't it be sent empty?**

*I'm wary of deleting `Type` from my Managed Agents text blocks. Surely the Claude API needs that value?*

It still receives it. In Go SDK v2 (Claude API version `2026-10-21`), a required `Type` field with a single possible value marshals as that value when omitted, so deleting it from a request is the right fix:

```go
anthropic.BetaManagedAgentsTextBlockParam{
	Text: "Hello Claude!",
}
```

When reading a response, the enum constant no longer exists, so compare with the string. For the beta agent message event:

```go
switch event.Type {
case "agent.message":
}
```